How does text from a long-running Claude Fable 5 agent get to the screen unaltered in the middle of a task? It travels as the input of a tool call, and summarization is never applied to tool inputs. The application takes that input, shows it in the interface as is, and answers the call with a brief acknowledgement for the tool result. A client-side tool built to work this way is a send-to-user tool.